**`Get-AppxPackage -AllUsers -Name Claude` after the removal**

`Get-AppxPackage -AllUsers -Name Claude` lists the installed Claude packages on a Windows device. An administrator runs it again after removing the standard Claude Desktop on third-party (3P) package. If a package still shows up, the administrator doesn't provision the offline package, doesn't have users sign out, and contacts their Anthropic representative.

```powershell
Get-AppxPackage -AllUsers -Name Claude
```